An operations analyst inherits a shared inbox crowded with old system alerts. She wants to clear some and change others without addressing each email individually.

The Zoom Mail API has two batch operations under its Messages tag. They are listed in `references/mail.md`, the Mail reference in the `rest-api` skill of the partner-built Zoom plugin for Claude, in the `anthropics/knowledge-work-plugins` repository:

```
POST /emails/mailboxes/{email}/messages/batchDelete  batch_delete_emails
POST /emails/mailboxes/{email}/messages/batchModify  batch_modify_emails
```

`batch_delete_emails` is summarized as "Batch delete the specified emails," and `batch_modify_emails` as "Batch modify the specified emails." Both use POST, including the deleting one, whereas removing a single email uses DELETE on `/emails/mailboxes/{email}/messages/{messageId}`. The path segments are camelCase (`batchDelete`, `batchModify`), while the operation IDs use underscores.